`setup` is the setup component of the Claude Enterprise MCP tunnel stack, the containers that connect private Model Context Protocol (MCP) servers to claude.ai. It creates the server certificate for the proxy (`mcp-proxy`) and the certificate authority (CA) that signs it. Using a setup token, it adds the CA to the tunnel so that Anthropic can verify the certificate. Scheduled runs of the component renew that certificate.